A refused delete does not always leave External Storage untouched. If the storage is `draining`, the refused request can begin an irreversible removal, which one more Terraform destroy completes. Whether this has happened shows in the read-only attribute `status.draining.removal_started`, which is then true. The attribute belongs to `anthropic_beta_external_storage`, a resource in the Anthropic Terraform provider.